**Which kinds of limit can show up in a spend report?**

Priya, a finance analyst, wants a report of each member's spending cap, and she needs to know what categories to expect before she builds her spreadsheet columns. Her platform team uses the Anthropic Terraform provider, which is public beta software that manages an Anthropic organization as code.

The provider's `anthropic_effective_spend_limits` data source returns a list called `items`. Each item has two read-only nested attributes, `scope` and `source`, and both share the same seven variants:

- `organization`
- `organization_service`
- `rbac_group`
- `seat_tier`
- `usage_tier`
- `user`
- `workspace`

Because `items.scope` and `items.source` list identical variants, Priya can use one set of seven categories for both columns. All of them are read-only, so her team reads them from the data source and does not set them in configuration.